`DELETE /v1/user_profiles/{id}` is the last step once you've archived the Claude Platform workspaces attached to a user profile. Send it through a workspace that isn't archived. If the API returns a `400`, follow the error message, which can give a time to wait before you retry. After the delete succeeds, each archived workspace keeps showing the deleted ID in `user_profile_id`, and you can't clear that value.